When a Claude Code turn changes no files, the diffs from the earlier editing turn can still be reviewed. They remain on hand up to the point where another turn edits files, provided Claude Code has not restarted and the plugin has not reloaded. This is how long a replay lasts in Replay Theater, the mod from anthropics/claude-code-playground that steps through Claude's edits one diff at a time.